An events coordinator is planning an internal tech day and wants to restage a session in which a crowd watches an AI build software on screen. She needs to know who does what.

The onboarding guide of anthropics/riv2025-long-horizon-coding-agent-demo, an autonomous agent that builds web apps from GitHub issues, names two audiences. The first is the operator, the person who prepares and starts a build. The operator configures `PROJECT_NAME`, pushes the Docker image and creates the GitHub issues that trigger builds. The second audience is the demo attendees, who watch the agent build a real app live. The project was shown this way at re:Invent 2025. Whoever she picks as operator should know that the repository has since been archived and is no longer maintained.